Shipping a prompt change while sessions are mid-task is safe in Claude Managed Agents, because those sessions are not broken by the update. Should the new system prompt turn out worse, fresh sessions can reference the earlier configuration until the problem is found. And a setup known to work can be reused exactly by naming it at session creation with `{type: "agent", id, version: 3}`. Safe iteration, rollback and reproducibility all come from one mechanism, agent versioning, in which each changing update yields a new immutable, numbered version.